Owners look over a monthly close on screen before sending the packet to their accountant, which is why a "Best for skill" output preference resolves to a visual HTML artifact. The same house-style page is the default, and it is additive: the chat summary, the xlsx workbook and the PDF are still delivered. Claude checks the `Output preference` entry in the `## Business context` block to choose the form, and markdown is never the default. These delivery rules come from the month-end-prep skill in Anthropic's Small Business plugin.